**Q: Experienced Rosetta user here. Am I right that Binder Gauntlet won't report Rosetta or FoldX energies unless I set those tools up myself?**

That's right. The guide for Binder Gauntlet, the binder-design skill in anthropics/life-sciences, groups these under physics-based and licence-gated checks. Rosetta or FoldX energies, and dedicated predictors for aggregation, solubility and T-cell epitopes, stay under "not checked" in the validation dossier until you supply them. The dossier is the document that records the run's checks and lists what was not assessed.

To change that, add the tools to your image and to `TOOLS.md`, the file that tells Claude how to call each tool. Once they are in both places, the skill uses them.